An intercepted connection and a newly added host key can trigger the same warning while an administrator tests an SSH or SFTP server for the Claude Desktop older-servers change (Claude for Government and Claude Desktop on third-party, or 3P). The deciding question is whether anyone added a host key to that server recently. When the answer is no, leave all saved keys alone, trust no key, and bring in the security team. The warning reads `REMOTE HOST IDENTIFICATION HAS CHANGED` and comes from this check:

```bash
ssh -o "KexAlgorithms=-diffie-hellman-*,mlkem*,sntrup*" -o "HostKeyAlgorithms=-ssh-dss*,ssh-rsa*" -p 22 git.example.com
```